**Writing `BetaDialogDismissed` and `BetaNavigationRefused` entries**

`BetaDialogDismissed` takes a `kind` and a `message`, while `BetaNavigationRefused` is written with no arguments. The first records a native dialog that your browser driver dismissed, and the second records a navigation that its request hook blocked. Both belong in the `state_changes` of the driver's state report in the beta SDK browser toolset. Python uses classes from `anthropic.tools.browser`, and TypeScript uses plain objects:

```python
anthropic.tools.browser.BetaDialogDismissed(kind=..., message=...)
anthropic.tools.browser.BetaNavigationRefused()
```

```typescript
{ type: "dialog_dismissed", kind, message }
{ type: "navigation_refused" }
```